"Recursive" is the word the email-agent demo in anthropics/claude-agent-sdk-demos uses for its listener design. You write a listener in TypeScript, the listener calls AI through `context.callAgent()`, the Claude subagent sends back a schema-validated structured response, and the listener makes decisions from that response. The cycle repeats as needed, since any listener can spawn multiple agents. The demo's finance example labels its `callAgent()` branch as applying once `callAgent` is implemented.